`/seo-audit` is a command in the Marketing plugin for Claude that runs a comprehensive audit of SEO, or search engine optimization. The audit has five parts: keyword research, on-page analysis, content gaps, technical checks and competitor comparison. Assessing a site's SEO health and finding keyword opportunities are among the uses it is meant for.